A firmware-auditing tool on Claude Mythos 5 lets its working model consult a second model on tricky findings. The developer searches the Python codebase for the main model constant, updates it, and considers the upgrade done.

```python
model = "claude-mythos-5"  # Before
model = "claude-mythos-5-2"  # After
```

That edit is correct, but a second model name is involved. The consultation uses the advisor tool, which is in beta. The model doing the work is the executor, and the advisor has its own `model` field. With Claude Mythos 5.2 as executor, that field has to be `claude-mythos-5-2` or `claude-fable-5-2`, so an advisor left on an older model must be changed in the same release.

Claude Mythos 5.2 is available only to organizations verified through Anthropic's verification programs, so confirm access before switching the IDs.